**Q: I administer Claude Code for our team. How do I enforce strict sandboxing centrally, and does it have side effects for our iOS developers?**

Deploy both keys in `managed-settings.json`. The first turns the sandbox on, and the second stops Claude from retrying commands outside it with the `dangerouslyDisableSandbox` parameter, which is what strict sandbox mode means:

```json
{
  "sandbox": {
    "enabled": true,
    "allowUnsandboxedCommands": false
  }
}
```

Your iOS developers may notice one effect. When managed settings have `sandbox.enabled` as `true` and `sandbox.allowUnsandboxedCommands` as `false`, Claude's iOS Simulator tools can be off on Claude Desktop v5.1231.0 or later. Commands matching `sandbox.excludedCommands` also remain able to run outside the sandbox.